**Naming a tool inside a web fetch filter (Claude Messages API)**

When a web fetch tool filter in the Claude Messages API needs to single out particular tools, it lists them in its `tools` list. Each entry carries a fixed type and the tool's name as a string, and that name has to match a tool which the request itself declares in `tools[]`. For a request that declares a tool called `my_tool`, an entry looks like this:

```json
{"type": "tool_reference", "name": "my_tool"}
```

The API reference calls this entry a `WebFetchURLSourceToolReference`.